**Q: I was told to check a "data retention requirement" before deploying Claude Opus 5.6 in Microsoft Foundry. What is it, and who can tell me about exceptions?**

Claude Opus 5.6 belongs to a group called Covered Models. On Claude in Microsoft Foundry, these models require 30-day data retention. The exception is for customers who qualify to use them with zero data retention, and your account team is the one to ask whether you qualify.

If your Azure subscription has Legacy zero data retention (Legacy ZDR), read "Legacy zero data retention on Foundry" for how to use Covered Models from that subscription. Note as well that Opus 5.6 (`claude-opus-5-6`) is offered only as Hosted on Anthropic in Foundry.